A research question that needs many web searches may not finish in one Claude Messages API request. Server tools run in a server-side sampling loop, and by default that loop stops after 10 iterations. To let Claude finish, the application places the response it received into `messages` as an assistant message, without editing it, and resends the request with no user message after it. The signal that this step is needed is `stop_reason` equal to `pause_turn`. When the request enables the beta Resumable Messages feature, the continuation uses the resumption token.